**`tau2.voice.utils.audio_preprocessing`**

`tau2.voice.utils.audio_preprocessing` is a module in Sierra's tau2-bench benchmark that imports `audioop` unconditionally. According to the τ-bench setup guide of Anthropic's "Picking the Right Model" workshop, the base import chain pulls this module in:

`tau2.cli` → `runner` → `evaluator` → `agent.base.streaming` → `voice.utils.audio_preprocessing`

Since the chain begins at the CLI, the import happens on every `tau2 run`. Python 3.13 no longer ships `audioop` in its standard library, so each run on that version crashes until the `audioop-lts` backport is installed.